The `access_type` setting of a Claude API user profile (the record for one end customer) reflects how that customer reaches Claude. It has one value for each route:

| Value | End customer | How it gets set |
| --- | --- | --- |
| `application` | Uses your product | Default, applied when `access_type` is omitted |
| `passthrough` | Is a company buying API access from you, such as through your gateway | Must be sent explicitly |